An architect shares a link to her design proposal, and the homeowner writes back that it won't open for him. The proposal is a Claude Slides deck, made in a conversation with Claude, and people invited to one need a Claude account, which he doesn't have.

For someone who can't open the link, the answer is Download: she saves the deck as a file and sends that. The formats include Web page (.html), Current slide as an image (.png), PowerPoint, current fonts, and PowerPoint, basic fonts. She picks according to what the homeowner needs. For the entire proposal she can send the web page or one of the PowerPoint files. When he later asks to see only the kitchen layout, she opens that slide and downloads it as a .png.